Workload authorization grants (WAG) are a beta part of agent identity in self-hosted Claude Managed Agents. They let the server that you host obtain an OAuth access token for each agent, in place of a token that you supply yourself. With those tokens, agents can call MCP servers that an authorization server protects.